**Does OAuth sign-in need to pass through the MCP tunnel?**

Two questions settle this for a Claude Enterprise MCP tunnel. Is the authorization server that handles sign-in for your MCP server located inside your network? Does it have a source-IP allowlist that blocks Anthropic? A yes to either one means that you give the authorization server its own route, next to the route for the MCP server. Apart from such an authorization server, the only things that belong in the route list are MCP servers that require OAuth, so a server without OAuth should stay out of it.